"What does the AI actually do during one of these investigations, and how many has it run?" a trainee security analyst asks her mentor about eSentire. Anthropic's case study on the managed detection and response provider answers both parts. Its Claude-powered Atlas platform ran over 120,000 autonomous investigations across eSentire's full customer base in 12 months. Each averaged 44 tool calls, which are actions the agent takes on its own to fetch or analyze data. The calls included querying threat intelligence, correlating signals across SIEM (security information and event management) and endpoint telemetry, and analyzing identity activity. They also covered reconstructing attacker behavior across process and network data and connecting findings across workflows.